An online grocer's platform team is planning maintenance on the service that approves staff prompts to Claude. Someone asks what employees will experience while it is down.

For Inference hooks, the Claude Enterprise feature that asks an AI security server (an HTTPS service run by the organization or its security vendor) for an allow or deny verdict, the answer lies in the failure handling setting. It determines the outcome in three cases: the server is unreachable, it returns an error, or it doesn't respond within the verdict timeout, which is 5 seconds by default.

The setting offers two outcomes. One blocks the request, so staff are stopped while the server can't answer. The other allows the request to proceed without inspection, so work continues unchecked. The team should review which outcome the organization has chosen before the maintenance begins.